Pre-Start (Before Day 1) is the first checklist in the plan template of the `/onboarding` skill, part of Anthropic's HR plugin (`human-resources`) in the GitHub repository anthropics/knowledge-work-plugins. It holds six tasks to finish before a new hire arrives:

```markdown
### Pre-Start (Before Day 1)
- [ ] Send welcome email with start date, time, and logistics
- [ ] Set up accounts: email, Slack, [tools for role]
- [ ] Order equipment (laptop, monitor, peripherals)
- [ ] Add to team calendar and recurring meetings
- [ ] Assign onboarding buddy: [Suggested person]
- [ ] Prepare desk / remote setup instructions
```

The bracketed text marks placeholders for the role's tools and the suggested buddy.